Marcus wrote a check that treats a customer detail as supplied whenever its key exists in the JSON reply. His travel-booking tool now reports an email hash for customers whose email hash he never sent.

The cause is how Create User Profile on the Claude API (`POST /v1/user_profiles`) fills its response. Inside `external_user_details`, the object holding details as the platform states them, every field is present, and any field the platform has not supplied is `null`. A request without `email_hash` and `name_hash` returns:

```json
"external_user_details": {
  "account_status": "active",
  "country": "US",
  "email_hash": null,
  "entity_type": "business",
  "name_hash": null,
  "onboarded_at": "2024-11-02T08:15:00Z",
  "reference_id": "user_12345"
}
```

Marcus changes his check to compare each value with `null`. The whole object is absent under the legacy `user-profiles-2026-03-24` and `user-profiles-2026-08-18` beta headers.